Claude in a FedRAMP High or DoD Impact Level 2 (IL2) environment is set up in three steps, as Anthropic laid out on April 2, 2025. First, the agency creates a Google Cloud environment with Assured Workloads, Google Cloud's security and compliance controls for government workloads, configured for FedRAMP High or IL2. Second, it accesses Claude models through the Vertex AI Model Garden. Third, it begins building with Claude using the Vertex AI API endpoints.